The "Projected total" is a figure displayed on the Billing page of an organization on a Claude Team plan. It is not inclusive of taxes. An organization reading that number should keep in mind that any applicable taxes are outside it, and that tax handling for the Claude Team plan varies by region.